**Renewing your own certificate for a corrected MCP tunnel domain**

Renewal isn't automatic, and it isn't always needed, when you correct the domain or ID of a Claude Enterprise MCP tunnel that uses your own server certificate. You start by checking the certificate against the correct domain and renew it for that domain only if a check fails. Docker Compose installs add a per-host comparison between the correct domain and the names in `data/tls.crt`. Those names come from:

```bash
sudo openssl x509 -in data/tls.crt -noout -ext subjectAltName
```